**Post-incident review: duplicate Claude user profiles after a scale-out**

This review describes an illustrative service that calls the Claude API for its customers. Each end customer should have one user profile, a record whose `uprof_` ID lets Anthropic tell that customer's traffic apart.

**What happened.** During a traffic spike, the service started many new instances. Each kept profile IDs in memory and called `POST /v1/user_profiles` for any customer it hadn't seen. Customers ended up with several profiles, and create calls began to return `429`.

**Causes**

1. *No shared ID.* The create endpoint isn't idempotent, so each call made a new profile, even when `reference_id` (the service's own ID for the customer) matched an existing one. The returned `id` belongs on the customer record, where all instances can read it.
2. *A misread limit.* The team took the `429` to mean that the organization had too many profiles. No such cap exists: an organization can hold any number. The rate of creation is what's limited, and the error carries a `retry-after` header.

**A proposed fix that was rejected.** One engineer suggested letting the browser store the ID and return it with each call. A value from the client can't be trusted, because one customer could then send requests under another customer's profile.

**Actions**

- Create the profile at onboarding and write its `id` to the customer record.
- Look the ID up from that record for the signed-in customer.
- Set the `anthropic-user-profile-id` header in one place, the API client wrapper, on every request made for a customer. Its value is the `uprof_` ID, not the service's own customer ID.
- Honor `retry-after` on a `429`.
- Before registering the remaining older accounts in bulk, contact the Anthropic account team, who can raise the limit for that job.